Nadia's MCP server tracks orders for an online shop. A partner's agent cannot hold a connection open and asks to be called at its own URL whenever an order arrives. Nadia wants each such registration to lapse within half an hour unless the partner renews it.

Webhook mode in the MCP Events Extension (SEP-3415, created 2026-10-05, status Final) fits. Under its non-normative SDK guidance, the SDK gets events either from an internal polling loop or from direct `server.emit()` calls, then POSTs them with HMAC signatures to the subscriber's callback URL. Each subscription has a TTL (time to live), granted within a cap that the server configures. The Python example sets the cap like this:

```python
server = MCPServer(
    webhook_ttl=timedelta(minutes=30),
)
```

If the partner suggests a longer TTL, it is clamped to at most 30 minutes, and the partner's client refreshes the subscription before it expires.